An operations manager at a publishing house is puzzled: one editor holds a role that does not grant a certain connector in Claude, yet the editor uses it daily. Two rules of RBAC (role-based access control) Roles in Claude Enterprise can explain this. First, these roles limit only members whose organization role is `managed`. Second, a `managed` member may use a connector when any one of the RBAC Roles they hold grants it, so a second role can supply the access. A grant does not override the Connector's own settings: its `enabled` switch and `tool_policies` still apply. To see each role's grant, the manager can call List Connector RBAC Roles (`GET /v1/organizations/connectors/{connector_id}/rbac_roles`) with `anthropic-beta: ce-connectors-2026-09-16`. This beta API excludes Claude Console organizations and organizations with HIPAA readiness enabled.